**My understanding is that when a report run returns a link, Claude just passes it to me and doesn't open it to pull numbers. Is that correct?**

That is correct for Anthropic's Claude for Financial Advisors plugin. The rules in `partials/rules/report-only-systems.md` cover portfolio systems that run reports but return no structured holdings, and they tell Claude to give the advisor the link to the finished report, along with what the report is and the period it covers. Claude is told never to fetch the link in order to extract figures, and never to treat having produced a report as having read its data. The rule's heading sums it up: "A report run returns the report, not data you have read."